For a year, Olu has kept his grant-writing chats and reference PDFs grouped together in claude.ai. A colleague mentions that Claude splits her work into parallel tasks and tracks them, and Olu can't find anything like that in his own space.

What Olu has is a classic project, the earlier kind of project in claude.ai chat and Cowork. It groups conversations and reference files, but it has no threads and no Project coordinator. His colleague uses the newer Projects feature of Claude Code, in public beta, where Claude coordinates work from one conversation and starts a thread for each task.

Once Projects is on for him, Olu can upgrade a classic project he created from that project's page. Some can't be upgraded, such as a shared or archived project. After an upgrade the original is archived and can be restored.